A candidate model's breaking changes are the adjustments that existing Claude API code needs in order to run on that model. In a latency benchmark they are applied before any timing starts, either in a test runner or behind a flag, so that the candidate runs the way it would ship. Without this step the measured seconds are not representative. The full migration is a separate job, reserved for the one Claude model that the team then decides to move to.